**Why `response.content[0].text` fails only on some responses**

An intermittent failure on this Python line points to thinking:

```python
answer = response.content[0].text
```

Whenever a Claude API response includes thinking, the first position holds a `thinking` block, and such a block lacks a `text` field. Selecting by block kind works whether or not Claude thought, and the field that gives the kind is `type`:

```python
texts = [b.text for b in response.content if b.type == "text"]
```